**Our platform team prefers every cluster to be self-contained. Why would we reuse one certificate authority across the clusters behind our MCP tunnel in Claude Enterprise?**

Because of a limit on the tunnel itself: a Claude Enterprise MCP tunnel holds no more than two certificate authorities (CAs). Every install of the tunnel stack that has a setup token adds one, so self-contained clusters use up that allowance quickly, and a later CA replacement needs spare room.

The recommended setup is to bring your own CA and share it between the clusters, which keeps that room available. Sharing has a consequence when you retire a cluster: leave the CA in place while a remaining install uses it. Once a CA is revoked, requests fail immediately on any install still using it, until an Owner adds it again or you replace it.